Mateo, a freelance web developer, leaves a terminal window untouched for as long as Claude Code works on a refactor. He assumes the conversation has to stay on screen for the work to continue.

A background session in Claude Code's agent view (research preview) removes that chore. Each one is a full Claude Code conversation that keeps running with no terminal attached. Mateo runs `claude agents`, types the refactor task and presses `Enter`. He can then open the session, reply to it and leave again whenever he wants.

Closing agent view doesn't stop the work. Mateo presses `Esc` to get his shell back, and the refactor carries on. The next time he runs `claude agents`, the session reappears in the list.